A junior programmer sees a mailbox path in a sample workflow and asks a colleague whether he can treat it as the official spelling, or whether there is a better place to confirm it.

In the partner-built Zoom plugin for Claude (repository `anthropics/knowledge-work-plugins`), the `rest-api` skill separates two jobs. The file `references/mail.md` is for endpoint discovery and inventory of the Zoom Mail API. Its methods and paths are generated from the official Zoom API Hub `paths` object. The skill's examples folder, written `../examples/` relative to the reference file, is for orchestration patterns. The reference says to use it for those patterns, "not as the canonical source of path names."

He confirms the method and path in `references/mail.md` and turns to `../examples/` for the orchestration pattern.